A consultant, Olu, supports one client on AWS and another on Google Cloud. His helper function takes a workspace ID and always puts it in a header, and he wants to check that against both platforms.

The two platforms place it differently for the Managed Agents Update Deployment endpoint (beta), which edits a deployment, a configured instance of an agent.

On Google Cloud (Anthropic managed), the workspace ID is a segment of the URL path:

```
.../locations/global/workspaces/$ANTHROPIC_GOOGLE_CLOUD_WORKSPACE_ID/invoke/v1/deployments/$DEPLOYMENT_ID
```

On Claude Platform on AWS, the URL has no workspace segment and the ID is sent as a header:

```bash
-H "anthropic-workspace-id: $ANTHROPIC_AWS_WORKSPACE_ID"
```

Olu's function needs a branch: build the ID into the path when the host is `claude.googleapis.com`, and add the header when the host is `aws-external-anthropic.$AWS_REGION.api.aws`.